**Q: I've enriched a lead with the Apollo plugin and want to keep them. What actually happens if I choose to save them or put them in a sequence?**

These are two of the next actions that the Apollo plugin's enrich-lead skill offers after the contact card. Choosing "Save to Apollo" has Claude create the person as a contact through `mcp__claude_ai_Apollo_MCP__apollo_contacts_create`, with the deduplication option set:

```
run_dedupe: true
```

Choosing "Add to a sequence" works differently. Claude is told to ask you which sequence you want and then run the sequence-load flow. The plugin's README lists `/apollo:sequence-load` as the skill that loads leads into an outreach sequence.